**Format of the assistant message returned by Amazon Bedrock**

The assistant message that Amazon Bedrock returns from Claude follows exactly the same format as a user message: a role and a content list. Only the role differs, `"assistant"` instead of `"user"`. This consistency makes it straightforward to chain requests together and alternate the two types for a longer conversation. In Python, the two shapes look like this, with an illustrative reply:

```python
user_message = {"role": "user", "content": [{"text": "What's 1+1?"}]}
assistant_message = {"role": "assistant", "content": [{"text": "2"}]}
```